Cyber Verification Program participation can sit alongside Enterprise Frontier Safeguards (EFS), which is in beta on Claude Platform on AWS. That compatibility doesn't extend to every Anthropic access program, because some of them can't be combined with EFS. For this reason, tell your Anthropic account team or Anthropic support which programs your organizations use when you seek EFS access.